Before a workshop, an IT administrator named Dario must prepare twenty laptops so that attendees can run an example agent without setup trouble. He needs a checklist of what each machine must have.

The example is the `agents` project in anthropics/claude-quickstarts, an educational implementation of agents on the Claude API. It has four requirements:

- Python 3.10+
- A Claude API key, set as the `ANTHROPIC_API_KEY` environment variable
- The `anthropic` Python library, 2.0 or later
- The `mcp` Python library, 2.0 or later

Dario checks each laptop against this list. A machine running Python 3.9 falls short, and so does one with an `anthropic` or `mcp` version older than 2.0. The key must also be present in the environment under that exact name, `ANTHROPIC_API_KEY`.